The `thread` field on `/v1/messages` turns on message threads in the Claude API. Anthropic holds a thread's contents, namely the conversation, system prompt and tools, in memory, encrypted under a server-managed key. They are never written to durable storage and are deleted no more than 1 hour after the thread was last used. Message threads are eligible for neither zero data retention (ZDR, Legacy or the beta EFS) nor HIPAA readiness, but using them does not affect your use of other ZDR-eligible features.